`open /data/tls.key: permission denied` is an exit error from mcp-proxy, Anthropic's proxy in a Docker Compose MCP tunnel. It occurs when the server's TLS key file has mode `0600` while the proxy runs as a non-root user. The `/create-docker-mcp-tunnel` command, which builds a local-testing setup, gives this fix:

```bash
chmod 644 data/tls.key
```